A data analyst named Tomás sees "Could not read Claude Code config" from `claude import`. He suspects a stray comma he typed last week in `~/.claude.json`, the file where Claude Code stores account details and per-project state, and he would rather not lose the changes he made by hand.

Claude Code gives him two ways out. The first is to launch it with no arguments; it detects the invalid file and offers to reset it. After that he runs the import again:

```bash
claude
claude import
```

The second suits Tomás better because it keeps his manual edits. He opens `~/.claude.json` in an editor, corrects the JSON syntax so the file parses, saves it, and reruns `claude import` without resetting anything.